**File host statuses in the Claude developer portal**

**In review** is the status each file host of a Claude connector shows until a reviewer decides, after which it reads **Approved** or **Not approved**. Clicking **Needs your reply** or **Not approved** lets the developer answer the reviewer or see the reason. After approval, allow five minutes before using a new host for file transfers, which use an experimental MCP extension. The trash can button on a host's row removes it, and a reviewer approves removals too.